**Q: My Linked billing code exchange just came back `unauthorized_client`. Is the code burned? Does the customer have to start over?**

Check whether your OAuth app has a default workspace, the workspace where requests with customers' access tokens run. In the last step of linking, your back end trades a one-time code for a connection to the customer's organization, and that trade is refused with `unauthorized_client` if the app has no default workspace. When that's the cause, the code isn't used up. Set the workspace on the app's **Client authentication** tab in the Claude Console, then send the same code again within its 5 minutes. A saved change can take a few minutes to reach `auth.claude.com`. Linked billing is in beta on the Claude API.